One sentence saying why a message exists, and what it moves the reader toward, is required for every email in a sequence that Claude drafts under Anthropic's Marketing plugin. Six other items accompany it: segment or condition notes, timing, a primary call to action, body copy, preview text and a subject line. Together these seven elements form the Individual Email Design step of the email-sequence skill, published in the knowledge-work-plugins GitHub repository.